**Oops, say I load someone into my Apollo sequence who shouldn't be there, or who I want to hold off on for a while. Can the sequence-load skill help afterward?**

It can. The `sequence-load` skill in the Apollo plugin for Claude Code and Cowork ends by offering four next actions, and two of them cover your cases. To remove specific contacts, it uses `mcp__claude_ai_Apollo_MCP__apollo_emailer_campaigns_remove_or_stop_contact_ids`. To pause a contact, it re-adds the person with `status: "paused"` and an `auto_unpause_at` date. The other two options are loading more, which finds and adds another batch of leads, and reviewing the outreach sequence, which shows its details and all enrolled contacts.